Waiting at a train station, a startup founder follows a coding session on her laptop from her phone. She would prefer to read Claude's answer while it is being composed, so she can decide on a next step before her train arrives.

She is using Remote Control, which brings a session's replies to a phone or browser. In Claude Code 2.1.326, those replies began streaming to the phone or browser as they are written. Streaming covers sessions from three places:

- `claude remote-control`
- Claude Desktop
- VS Code

Whichever of the three her session runs in, the text now appears on her phone as Claude writes it. The release also improved how secrets are masked in push notifications, and that change applies to notifications from both Remote Control and cloud sessions.